For months, a university IT team's script has saved a copy of their Claude Desktop settings. After a colleague tidied up old keys, every run started failing, though nobody had touched the script.

The script reads the Enterprise Admin Console configuration from the Admin API at `https://api.anthropic.com/v1/organizations/desktop_config`, and the status it now gets is `401`. That status means the key in the `x-api-key` header is unknown, deleted, disabled, or expired, which fits a cleanup.

If the key is gone, the Primary Owner signs in at claude.ai, switches to the Claude Desktop deployment's organization, opens **Organization settings > API**, and clicks **Create key**. A backup script needs the `read:desktop_config` scope. The key can't be viewed again, so it must be copied at once and placed in the variable the script reads, such as `ANTHROPIC_ADMIN_KEY`.